Freight quotes start with a postcode box. A shipping-rate agent on `claude-opus-5` sends three actions together: click the box, enter the postcode, press a key. The click misses because the page changed, and the developer must decide what to report for the other two.

The Claude API's browser use tool (`browser_toolset_20260801`) lets Claude batch several member calls in one turn. When the `left_click` fails on a stale element reference, it gets an error describing that. The `type` and `key` calls after it are not run, and each receives a separate error result under its own `tool_use_id`:

```json
{
  "type": "tool_result",
  "tool_use_id": "toolu_01FkP8rTz6uYh2mNq4LsXw7v",
  "toolset_name": "browser",
  "is_error": true,
  "content": "Not executed: an earlier action in this turn failed."
}
```

Three calls therefore produce three results. Dropping the skipped ones would leave member calls unanswered, and the API rejects that with an `invalid_request_error`.